Mac users who manage software with Homebrew can add the Claude API's command-line sign-in tool with `brew install anthropics/tap/ant`. That route is for macOS. A command that covers Linux and Windows Subsystem for Linux (WSL) as well as macOS is the curl installer, `curl -fsSL https://platform.claude.com/install/ant.sh | sh`. Either command installs the `ant` CLI, after which `ant auth login` signs you in.